**Are credits and discounts reflected in reported Claude cost?**

Discounts are reflected and credits are not. The main spend figure that Claude Platform's beta Usage and Cost Analytics API reports has discounts applied but precedes any credits, and that field is `amount`. The list-price figure sits beside it as `list_amount`. No currency conversion is needed between rows, since `currency` is `"USD"` in all of them. These three fields, together with `requests`, make up the `cost` object in each row from `GET /v1/organizations/analytics/cost`.